**Postmortem: intermittent failures in an approval loop**

*Summary.* A Python client for a Claude Managed Agents multiagent session (beta) sometimes received a 400 error while allowing a subagent's tool calls. The session had no custom tools and didn't run in a self-hosted sandbox, which are the two conditions for using the loop below.

*Trigger.* The client read the primary thread, the session-level event stream, and reacted to events of this shape:

```json
{
  "type": "session.thread_status_idle",
  "id": "sevt_01ABC...",
  "session_thread_id": "sthr_01DEF...",
  "agent_name": "code-reviewer",
  "stop_reason": {
    "type": "requires_action",
    "event_ids": ["sevt_01XYZ..."]
  }
}
```

Inside the tool confirmation handler's event loop, with `stop` holding the event's `stop_reason`, it passed every listed ID as `tool_use_id`:

```python
for event_id in stop.event_ids:
    client.beta.sessions.events.send(
        session.id,
        events=[
            {
                "type": "user.tool_confirmation",
                "tool_use_id": event_id,
                "result": "allow",
            }
        ],
    )
```

*Cause.* The payload was well formed, and timing was the problem. On the primary stream, a subagent's idle event can come ahead of the `agent.tool_use`, `agent.mcp_tool_use` or `agent.custom_tool_use` events that `stop_reason.event_ids` names. The client sometimes confirmed a call whose event hadn't yet arrived, and such a confirmation can return 400.

*Fix.* The trigger moved from the idle event to the call itself. The handler now waits for each call's own event on the primary stream and sends `user.tool_confirmation` when that event's `evaluated_permission` is `ask`. The team noted the other spellings for its non-Python services: `evaluatedPermission` in Java and PHP, and `EvaluatedPermission` in C# and Go.